Two AWS gems with similar names appear in Ruby projects that use Claude on Amazon Bedrock. Running Anthropic's example that lists available models takes `aws-sdk-bedrock`, AWS's Bedrock client. The base install for the `bedrock-runtime` endpoint takes `aws-sdk-bedrockruntime`, paired with Anthropic's Ruby SDK, the `anthropic` gem at `~> 1.0`. A Gemfile covering both uses looks like this:

```ruby
# Gemfile
gem "anthropic", "~> 1.0"
gem "aws-sdk-bedrockruntime"
gem "aws-sdk-bedrock"
```